The Page 1 Investment Update, as laid out in the report template of the initiating-coverage skill in Anthropic's anthropics/financial-services repository, is the opening page of an equity research initiation report. At top left are a rating box and the details of the research analysts. At top right is Figure 1, a stock price performance chart. The main content consists of a gray header bar and 3-4 detailed bullets. A financial and valuation metrics table fills the bottom of the page.